A Quality Register row written by the `root-cause-capa` skill in Anthropic's Claude for Manufacturing plugin carries references, never content. The NCR (nonconformance report) and the 8D (eight-discipline corrective action report) appear only as their identifiers and a one-line summary. Nothing from the internal 8D's cost data goes into the register, and nothing from the redacted customer pack does either. The supplier signal stays on the plugin's Supply Chain page, while the register carries only the supplier-caused flag.